The cross-exam analysis in the exam-forecast skill (claude-for-legal law-student plugin) sorts findings by how often they appeared. Stable patterns showed up in most or all past exams and include subject weights, question style and professor hobby horses. The skill's example of a hobby horse is "always tests third-party beneficiaries even when it's a minor topic in class". Variable patterns showed up in some exams but not all, and include policy essays, open-book vs. closed-book differences and take-home vs. in-class differences.